# How to migrate beta user profiles code to Anthropic Ruby SDK 2.18.0

Version 2.18.0 of anthropic-sdk-ruby (2026-12-07) reshaped the beta user profiles resource. It stopped sending a beta value by default and took on the same fields as the generally available resource, plus `policy_attestations`. The enrollment URL method was kept.

**1. Replace the removed fields.**

| Removed in 2.18.0 | Use instead |
|---|---|
| `trust_grants` and its type | `programs` |
| `external_id` | `external_user_details.reference_id` |
| `external_user_onboarded_at` | `external_user_details.onboarded_at` |

**2. Stop passing the old beta values.** As of 2.18.0, a call that passed `user-profiles-2026-08-18` or `user-profiles-2026-09-04` got that older format back, and the SDK's types do not describe it.

**3. Opt in where you use attestations.** Both reading and writing `policy_attestations` required the beta value `platform-efs-attestation-2026-11-05`. Each value in `policy_attestations` is an object, or null to withdraw it.

**4. Leave the eligibility list calls alone.** The release added eligibility list methods for list, retrieve and download. They send `platform-efs-attestation-2026-11-05` themselves, so your code does not have to pass it.

**5. Adopt the other additions as needed.** Beta user profiles gained `programs`, `enforcement_status` and `enforcement_actions`, along with a filter on enforcement status when listing profiles.

Before upgrading, search the codebase for the three removed names and the two older beta values. Each match is a line that needs one of the changes above.